Dana, a product manager at an events company, is scoping a desktop app for large online sessions. Her wish list includes audience questions, polls and a shared drawing space, and she wants to know whether the engineers' toolkit, the Zoom Meeting SDK Electron wrapper, has a place for them.

It does, in the layer of optional modules. The Meeting SDK Electron architecture guide in the Zoom plugin, a partner-built Claude plugin hosted in Anthropic's knowledge-work-plugins GitHub repository, lists five of them: raw data, webinar, AI companion, whiteboard and QA/polling.

Dana's questions and polls match QA/polling, her drawing space matches whiteboard, and webinar-style events match the webinar module. The guide lists these separately from the feature controllers for audio, video, participants, recording, share and chat, so her scoping document can show the optional modules as their own group of work.